While reviewing a pull request, a platform lead at an online bookstore notices that a teammate's key lookup script sends a dated header with each request. The teammate copied it from an example and cannot say whether the call depends on it.

The script calls the Admin API's Retrieve API Key endpoint, which returns information about one API key in the organization by its ID. For this endpoint, `anthropic-version` is an optional header whose value is a string. The documented example includes it with the value `2026-10-21`:

```bash
curl https://api.anthropic.com/v1/organizations/api_keys/$API_KEY_ID \
    -H 'anthropic-version: 2026-10-21' \
    -H "Authorization: Bearer $ANTHROPIC_API_KEY"
```

Keeping the header matches the example exactly, so the lead can approve it as written. The credential is the part with a firm requirement: the endpoint needs an Admin API key.